Grace runs a neighborhood bakery and has linked no software to Claude. She asks how the business is doing anyway.

For the business-pulse skill in Anthropic's small-business plugin, having nothing connected is "a supported path, not a failure." Claude is told not to stop and not to send the owner off to connect things. It asks once, in one short message, for:

- cash in the bank right now, and roughly what it was a week ago
- anything overdue, both invoices owed to her and bills she owes
- sales this week versus a normal week, even roughly
- anything already worrying her this week

From the answers, Claude builds the same one-page pulse and labels the source line "owner-supplied, not pulled." Any section without a number is skipped, so if Grace has no figure for sales, that part is left off.